**A short history of the Claude API in three dates**

**`2023-01-01`.** The initial release set the naming pattern: a Claude API version is identified by a date.

**`2023-06-01`.** The second version reshaped streaming, which the API delivers as server-sent events (SSE). Completions turned incremental. Where a stream once repeated everything generated so far, each piece now held only the new text:

```
Before:  " Hello"   " Hello my"   " Hello my name"
After:   " Hello"   " my"         " name"
```

Two further streaming changes shipped alongside. Every event became a named event in place of a data-only event, and the `data: [DONE]` event was removed as unnecessary. Outside the stream format, the version cleared two legacy values, `exception` and `truncated`, out of responses.

**`2026-10-21`.** The third and newest version changed the Messages API, the Admin API, and the Claude Enterprise Analytics API. It launched on these platforms:

- the Claude API
- Claude Platform on AWS
- Claude Models on Google Cloud (Anthropic managed)
- Claude Models on Google Cloud (Google managed)
- Microsoft Foundry
- Amazon Bedrock, for Claude 4.7 and later models

Amazon Bedrock is the one entry with a model condition, and earlier Claude models there keep the API version already in use.

For a developer choosing among the three dates, Anthropic's recommendation is the latest version whenever possible. Code samples that wait for `data: [DONE]` or inspect `truncated` reflect the format from before `2023-06-01`.